The acknowledgment letter template in the dsar-response skill, part of Anthropic's claude-for-legal privacy-legal plugin, opens a reply to a Data Subject Access Request (DSAR) or related request. It confirms the request type (access, deletion, portability or correction) and the date received, then restates the request in one sentence under "Your request, as we understand it." It also gives a target date for the substantive response, which is no later than the regime's statutory deadline, or the team's internal service-level agreement (SLA) if that is tighter.